**Reviewing a C# pull request that adds Claude on Amazon Bedrock. What should I check?**

For the `bedrock-runtime` endpoint, start with the package and its exact version:

```bash
dotnet add package Anthropic.Bedrock --version 0.14.1
```

This install predates API version `2026-10-21`, which Claude models numbered 4.6 or lower don't support on Bedrock. Then look at two constraints. The `AWS_REGION` environment variable has to be set, because version 0.14.1 can't use the region from the AWS configuration file. And if the project also references the `Anthropic` package, that reference must stay below version 13.

Should the change include Anthropic's example that lists available models, it needs AWS's Bedrock client as well:

```bash
dotnet add package AWSSDK.Bedrock
```